# Code Review: `search_tools` Returns Too Much

**Context.** This change adds progressive discovery to our Model Context Protocol (MCP) host. Definitions are still fetched with `tools/list`, but they are meant to stay out of the model's context until needed. The design has three layers: catalog (search), inspect (read one definition) and execute (call the tool).

**Submitted behavior.** Each search match carries its schema:

```typescript
search_tools({ query: "update salesforce record" })

→ [
    { name: "salesforce_updateRecord", description: "...", inputSchema: { /* full schema */ } },
    { name: "salesforce_upsertRecord", description: "...", inputSchema: { /* full schema */ } }
  ]
```

**Comment 1: keep the catalog concise.** In the three-layer pattern, `search_tools` belongs to a small set of meta-tools that the host exposes. It takes a natural-language query and answers with matching names and one-line descriptions only. An entry should look like this:

```typescript
{ name: "salesforce_updateRecord", description: "Update fields on a Salesforce object" }
```

**Comment 2: add the inspect step.** Full definitions, meaning input schema, output schema and documentation, should be fetched after the model has settled on a candidate, and for that single tool:

```typescript
get_tool_details({ name: "salesforce_updateRecord" });
```

For this tool the response holds its `name`, `description` and `inputSchema`. With that loaded, the model can make the call knowing the whole interface.

**Why I am requesting changes.** As submitted, every match puts a schema into context whether or not the model uses that tool. Separating the layers means loading only the definitions that are needed, which is how the pattern cuts token usage dramatically. The pattern can improve tool selection accuracy too, because the model concentrates on a few relevant tools rather than hundreds of irrelevant ones.